Hana, a technical writer, was browsing a GitHub repository about putting Claude in an incident channel when she found a chat log dated 2026-06-28 with named engineers fixing a broken build. She wondered whether she could quote it as a real outage in an article.

She cannot, because the log is invented. The On-Call Kit, in the repository anthropics/oncall-kit, keeps fictional incident threads as test fixtures, meaning sample data for testing, under this path:

```
test-fixtures/corpus/threads/
```

The file she opened, `INC-2031.md`, carries its status in the heading: "FICTIONAL — test fixture". Jordan Lee and Priya Shah, the people who post in the thread, are made up, and so is the incident they resolve. If Hana mentions the thread, she should describe it as a fictional fixture from the On-Call Kit.